A watchdog timer in a grant-proposal drafting tool was meant to cut short a slow request for guidance. When it fired, the drafting stopped too, and no guidance ever arrived.

The tool uses Claude Managed Agents (beta) with an advisor, a model that the session's primary thread consults mid-turn in a separate thread named `anthropic.advisor`. The watchdog sent a `user.interrupt` with no `session_thread_id`, which is a session-level interrupt. Sent during a consultation, it behaves as usual: it halts the whole session, every thread including the primary, and terminates the advisor thread with no advice delivered.

That is the right event for stopping all work. To drop only the consultation, the interrupt must carry the advisor thread's `session_thread_id`. The agent's turn then doesn't fail, and the agent continues after a generic notice.